To deliver a rich card with components to Zoom Team Chat from a bot, an application authenticates with the Client Credentials grant and makes this request:

```
POST https://api.zoom.us/v2/im/chat/messages
```

The scope involved, `imchat:bot`, gets added automatically. In the API Selection Guide of the Zoom Plugin's team-chat skill, this endpoint, grant, scope and message format are listed for the Zoom Chatbot API.